`anthropic-ratelimit-requests-remaining` and its companions `anthropic-ratelimit-requests-limit` and `anthropic-ratelimit-requests-reset` are attached to a Claude Tag API response, regardless of status, after the request has been checked against its budget. They report on that budget, either reads or changes. Requests refused earlier carry none of the three. Examples are a wrong key, scope or headers, an organization without the API (all requests return `404`), and an access error for an organization that isn't enabled for changes or has a restricted compliance configuration. The API is a beta for Claude Enterprise organizations only.